To be safe, the developer of a podcast hosting dashboard approves every action her agent requests, including a harmless custom tool called `fetch_episode_stats`. The API answers some of those approvals with a 400 error.

In Claude Managed Agents (beta), each custom tool call has an `evaluated_permission` value, the outcome of the tool's permission policy. When that value is `allow`, there is nothing to approve. The application, which runs custom tools itself, should execute the tool and send the custom tool result back to the session. A `user.tool_confirmation` event is accepted only for calls whose `evaluated_permission` is `ask`, which explains the 400.

The result still has to be sent. If a call is waiting when the session has nothing else to do, a `session.status_idle` event with `stop_reason.type` of `requires_action` lists it in `stop_reason.event_ids`, including custom tool calls that need a result.